**Q: I'm curious about the motivation here. What problem did CircleCI actually want its Chunk agent to fix?**

CircleCI was targeting maintenance backlogs. Its customers are engineering teams that focus on shipping new features, and while they do, test optimization, build fixes and pipeline improvements pile up. Technical debt compounds and gradually erodes the velocity those teams want to protect. CircleCI sees the problem intensifying because AI tools generate code faster than teams can maintain it. The goal behind Chunk, CircleCI's Claude-powered agent, was therefore an autonomous agent that could pick up routine maintenance and validate its own fixes before a human ever sees them.